`sensitiveHeaders` is a list in `internal/debugmiddleware` of the `ant` CLI, the official CLI for the Claude Platform. It matters for the `--debug` flag, which logs a request header in full when that header is not in the list. For this reason REVIEW.md in anthropics/anthropic-cli tells reviewers to report as Important a new request header that carries a credential and is missing from `sensitiveHeaders`.